Luis asked Claude where his money went last month, and Claude drew on his connected accounts to answer and made a chart. His roommate wants tips on budgeting, so Luis thinks about sending over the conversation. He has heard that raw tool data stays hidden in shared chats and assumes his numbers will be hidden too.

That assumption is wrong for what appears in the conversation. If Claude used linked accounts in Personal Finance, the shared snapshot shows the user's messages and Claude's responses, including any figures from those accounts. It can also show a chart or artifact that Claude made, figures included.

Luis's roommate would therefore see the amounts Claude quoted and could see the chart as well. With a public link, so could anyone else holding it. Luis can read through the chat before clicking "Share."